To trim the eval table for a theatre box-office assistant built on Claude, a developer has opened the code that reads the run directory and is about to fork it. All he wants is latency shown with a unit and his own pass/fail criterion.

No fork is required. In hillclimb reporting, the adapter turns a run directory into `state.json` for the renderer, and the built-in adapter passes `perf_fields` and `metrics` straight through from `.claude/hillclimb/<flow>/_state.json` when they are present. Each `perf_fields` entry has the form `{ id, label?, unit? }`.

```json
{
  "perf_fields": [
    { "id": "latency_s", "label": "Latency", "unit": "s" },
    { "id": "tool_calls" }
  ],
  "metrics": [{ "id": "right_seat", "label": "Right seat", "kind": "binary" }]
}
```

Writing that file overrides the report's columns while the built-in adapter stays untouched.